Access to a GitHub repo has to exist before @Claude, the agent tagged in a connected chat surface, can have that repo set for auto-cloning into new sessions. The permission comes first and is granted through repository permissions on an identity profile. Only a repo permitted there can be listed on an agent scope, and the listing carries no access of its own. That second list is called default source repos, and the ordering rule appears in the claude-tag-troubleshoot plugin's `config-guide` skill.